**cr-create and cr-review compared**

Among the seven skills in the GitBook plugin on the Claude Marketplace, two deal with GitBook change requests: cr-create and cr-review. They are companions. The plugin's listing describes cr-review as the reviewer side and cr-create as the authoring side over the same operations.

| | cr-create | cr-review |
|---|---|---|
| Side of the review | Author | Reviewer |
| Purpose | Drives an end-to-end GitBook docs review flow | Reviews GitBook change requests |
| Where it is run from | The agent | The agent |
| Route into GitBook | GitBook MCP server | GitBook MCP server |

On the authoring side, cr-create creates a change request, pushes content to it and requests reviewers. Pushing content covers two cases, since the skill both updates an existing page and creates a new page. Someone who has been asked to look over a change request, and did not write it, is on the side that cr-review serves.

What the two have in common is the channel: each works from the agent through the GitBook MCP server. The plugin also includes a connector called Gitbook, which connects to mcp.gitbook.com. The five other skills packaged with the connector and these two are build-integration, configure-site, document-code-change, write-docs and write-openapi.